**How to read a `data-consolidate` data quality report**

The `data-consolidate` skill in Anthropic's Claude for Manufacturing plugin produces an HTML data quality report written for a plant person rather than an engineer, so a supervisor or quality manager should be able to tell from it what to go fix.

1. **Start with the freshness banner and source inventory.** Each source is listed with its freshness and coverage window.
2. **Compare rows in with rows joined.** Stat tiles show the comparison, and the report gives it per entity.
3. **Read each mismatch class.** A class has a status pill and a plain heading such as "Format drift (class 2)", with its count, example rows and how many records would join if the fix were applied. Anything awaiting a yes sits in a proposal block.
4. **Check rules and flags.** Every normalization rule applied is listed, as is every integrity flag with its name, count and example rows. Where routings or actuals were read, expect time-unit flags naming both units, work centers with no cell, and the arithmetic behind each `probable_standard` row, or a note that the routing tab is missing.
5. **Trace any number to the figures block.** Each count there shows its filter. Before writing, Claude is told to confirm that exact plus normalized matches equal matched, and that the normalized total equals the sum of its classes.
6. **Look at the verbatim lookups.** The `_verbatim` columns hold values as a source printed them, and the report shows one search each for a format-drift, a revision-suffix and a case-and-whitespace spelling, because plant staff search by the number their MES prints. If only one system was read, the lookups and classes 2 to 5 say "not applicable: single-source run".